Deep into a long refactoring session with Claude, a fintech developer called Jonas edits one of his rule files to tighten a pattern. He wonders whether he has to quit and relaunch everything before the change counts.

He doesn't. Rules in the hookify plugin, from Anthropic's anthropics/claude-plugins-official repository, take effect immediately on the next tool use, with no restart needed. The reason lies in how the plugin is built: the hookify hooks are already loaded, and they read the `.local.md` rule files dynamically. Jonas saves his edited `.claude/hookify.*.local.md` file and keeps working, and the updated rule applies the next time a tool is used. To confirm it, he can ask Claude to do something the pattern should match, such as running `rm -rf /tmp/test` for a rule with the pattern `rm\s+-rf`.